**Decision guide: identifying a failure in the Claude SDKs**

The CLAUDE.md contributor file of anthropics/anthropic-sdk-typescript, the official TypeScript SDK for the Claude API, sets out rules shared by the Claude SDKs for different kinds of failure. These four questions separate them.

**Did the Claude API answer with an error response?** Read the error body. It contains `error.type`, `error.message` and `error.details`, and the specific failure is named by `error.details.error_code`. Whatever class the SDK's error has, an error for an API response exposes all four of these.

**Did the failure come as an `error` event inside a stream?** The response was already a 200 by the time the event arrived. For that reason the error never receives the class for a status or the class for a code. In the TypeScript SDK it is thrown as a plain `APIError` with no status. To distinguish one such failure from another, look at the `error.type` in the event.

**Did a tool fail while the tool runner was running it?** The shared rules do not count this as an SDK failure. The tool runner passes it on to the model as a tool result marked `is_error`.

**Is the resource missing from a platform client?** The TypeScript repository's platform clients live in `packages/{aws,bedrock,foundry,google-cloud,vertex}-sdk`. When a platform does not serve a resource, one of two things applies: the resource is absent from the client's type, or using it fails with an error stating that the platform does not serve it.